**Q: The agent from my breakout exercise in the Agent SDK workshop only runs on fake data. I assume it's disposable and a real version means a full rewrite?**

That assumption is off. A breakout agent built in Anthropic's Agent SDK workshop becomes a real agent once you swap its mock tools for real integrations. In the Python Claude Agent SDK, tools are defined with the `@tool` decorator, and that contract is the same whether the function returns mock data or calls a live API. You replace the mock implementation inside the tool with a real API call, for example to Jira or Salesforce, and the agent code doesn't change. The workshop uses mock data so that participants can focus on SDK patterns without setting up credentials or depending on third-party uptime.